Elena's pilot of the move from a cloud provider to Claude Enterprise went well on Windows and macOS. On the Linux build machines, Claude Desktop migrated nothing, though she can see `importThirdPartyHistoryIntoOrgUUID` in the settings file and no error appears on screen.

On Linux, Claude Desktop may have rejected `/etc/claude-desktop/managed-settings.json` as a whole. Reasons include the file's ownership, its permissions, or invalid JSON. After a rejection the app reads none of the keys in the file, the migration key among them.

To confirm this, she searches `main.log` in `~/.config/Claude/logs/` for the file's name:

```bash
grep managed-settings.json ~/.config/Claude/logs/main.log
```

She then checks that the file is owned by root, reviews its permissions, and verifies that the JSON is valid, with the organization ID written as a string in quotation marks.